`github.com/anthropics/anthropic-sdk-go/v2` is the module path of the Anthropic Go SDK, and each supported cloud platform has its own subpackage beneath it:

| Subpackage | Platform |
|---|---|
| `vertex` | Claude Models on Google Cloud (Google managed) |
| `googlecloud` | Claude Models on Google Cloud (Anthropic managed) |
| `bedrock` | Amazon Bedrock |
| `aws` | Claude Platform on AWS |
| `foundry` | Microsoft Foundry |

The clients in `aws` and `googlecloud` are in beta. An import appends the subpackage name to the module path:

```go
import "github.com/anthropics/anthropic-sdk-go/v2/foundry"
```